**Continuing a thinking conversation once a tool has run**

To let Claude Sonnet 5.5 finish its answer after your code runs a tool, send back everything it has seen and produced, exactly as it was. Thinking blocks, which hold the model's reasoning, are signed and bound to the earlier conversation, so the user's question keeps its wording and no block is edited, removed or reordered. In the Claude API's Python SDK, passing `response.content` straight through as the assistant turn does this:

```python
messages = [
    {"role": "user", "content": question},  # same text as the first request
    {"role": "assistant", "content": response.content},
    {"role": "user", "content": [{
        "type": "tool_result",
        "tool_use_id": tool_block.id,  # tool_block is the tool_use block
        "content": json.dumps(tool_result),
    }]},
]
```

A Claude Cookbook run of this unchanged replay returned `stop_reason=end_turn`.